**Briefing: BambooHR, Claude and global hiring**

*Subject.* The BambooHR listing in the Claude marketplace, with attention to what it offers companies that hire through BambooHR's employer of record offering.

*Background.* The listing, found at claude.com/marketplace/plugins/bamboohr, links a BambooHR account to Claude. Its general purpose is to let Claude look up employee records, manage time off, run HR reports, track hiring and keep goals moving.

*What depends on the employer of record offering.* Three further abilities come with a condition attached: they are described for customers who hire through BambooHR's employer of record offering. Those customers can also use the connection to see:

- their global workers,
- the onboarding steps that are still outstanding,
- the countries in which they can hire.

*Tool names to recognize.* The listing names the tools, meaning the individual operations available to Claude. Among them are `get-bhr-global-worker`, `convert-remote-currency` and `get-remote-contractor-eligibility-questionnaire-schema`. A tool named `calculate-date` is on the same list.

*Access.* Each request sent through the connection runs as the BambooHR user who set it up and works under the access of that account. The rule covers every request, so a look at global workers or onboarding steps is made as the connecting user, exactly as a lookup of an employee record or a report would be.